**Decision guide: is a project ready for auto mode on custom tools in Claude Managed Agents?**

Anthropic's changelog announced on December 9, 2026 that custom tools on Claude Managed Agents can take any permission policy, and that this includes `auto`, the policy under which the server checks each tool call. Three questions settle whether a project can adopt it.

**Which platform does the project use?** Auto mode for custom tools is offered for Claude Managed Agents in three places:

- the Claude API
- Claude Platform on AWS
- Claude Models on Google Cloud (Anthropic managed)

**Is a beta feature acceptable?** On all three platforms, auto mode for custom tools has beta status as of the December 9, 2026 announcement.

**How recent is the SDK?** This question determines the order of work. With a custom tool, the developer's app does the executing, and the server reports its verdict on each call in `evaluated_permission`. The tool runners and environment workers that ship in the latest SDKs look at `evaluated_permission` on the developer's behalf. Older tool runners and environment workers can run a call even though the server denied it. Anthropic's instruction for that case is to update first. A team on an older SDK therefore upgrades before it applies the `auto` policy to any custom tool, and a team already on one of the latest SDKs has the check handled by its tool runner or environment worker.